**Somebody sent me a link to a shared Claude conversation and there's something nasty in it. How do I flag it?**

You have two ways to report it. The in-product way is the "report" button on the shared content itself. The other is Anthropic's standalone reporting form, which is separate from the shared page. Both routes apply to all content within a shared Claude conversation, so any part of the conversation can be reported through either one. Reporting is open to Claude users and to members of the public when another user has shared problematic content publicly.